**After a merger, the stack moves to a different cloud**

Two security consultancies have merged, and the combined firm is shutting down its AWS accounts in favor of Microsoft's cloud. The developer of their penetration test reporting tool worries that Claude Mythos 5 will be lost in the move and starts sketching a proxy that keeps one AWS account alive.

No proxy is needed. Organizations verified through Anthropic's verification programs can reach Claude Mythos 5 on five platforms:

- Claude API
- Amazon Bedrock
- Microsoft Foundry
- Claude Models on Google Cloud (Google managed)
- Claude Models on Google Cloud (Anthropic managed)

The tool can move from Amazon Bedrock to Microsoft Foundry, changing its model ID from `anthropic.claude-mythos-5` to `claude-mythos-5`. The model's status remains "Active (verification required)", so the verification condition doesn't go away with the change of platform.